Choosing between quality and speed for the main agent of an Agent SDK workshop breakout (`anthropics/agent-sdk-workshop`, Python) takes one line of `config.py`. The workshop points to `"claude-opus-4-6"` when quality matters most and to `"claude-haiku-4-5"` when speed does. Left at its default, the main agent runs on `"claude-sonnet-4-6"`. The setting that holds this model name is `MODEL`.

```python
MODEL = "claude-opus-4-6"     # for quality
# MODEL = "claude-haiku-4-5"  # for speed
```